The `thinking` field, when omitted, leaves thinking off on Claude Opus 4.8. On Claude Fable 5.2, the same Messages API request runs with adaptive thinking, where the model determines when and how much to think:

```json
{
  "model": "claude-fable-5-2",
  "max_tokens": 1024,
  "messages": [{"role": "user", "content": "Classify this ticket."}]
}
```

Here `max_tokens` covers thinking plus response text, and the thinking tokens are billed as output tokens. Review every workload that ran this way on Claude Opus 4.8, revisit `max_tokens`, and lower `effort` where less thinking is wanted.